**Narrowing a long list of Claude Enterprise groups to those worth reviewing**

An organization may have many groups, and a membership audit concentrates on the ones that carry sensitive roles. To pick them out, open the audit by asking the Admin API for the full group list. Write down three things per group: its identifier, its label and its attached roles. In the response these are `id`, `name` and `role_ids`, and the last of them decides which groups go on to the member-by-member check.